**Letter to a new teammate about our OAuth credentials in Claude Managed Agents**

You asked why our code never renews users' Slack tokens. Anthropic does it for us, and here is how that works.

Each user has a vault, a Managed Agents (beta) collection of that person's credentials. For MCP servers there are three credential types: `mcp_oauth` for OAuth 2.0, `static_bearer` for a fixed token, and `wag` (workload authorization grants), where no token is stored and the agent calls an OAuth-protected server as itself rather than as a user. All three are keyed by `mcp_server_url`, and injection happens automatically once the agent connects to that URL in a session.

We use `mcp_oauth`, and its `auth` object includes this block (Python):

```python
"refresh": {
    "token_endpoint": "https://slack.com/api/oauth.v2.user.access",
    "client_id": "1234567890.0987654321",
    "scope": "channels:read chat:write",
    "refresh_token": "xoxe-1-...",
    "token_endpoint_auth": {
        "type": "client_secret_post",
        "client_secret": "abc123...",
    },
},
```

With `refresh` present, Anthropic renews the access token when it expires. Take care with `token_endpoint`. It receives every refresh request, it can't be changed after the credential is created, and it must belong to the OAuth flow that issued the refresh token.

Our `client_secret_post` value puts the client secret in the POST body. The alternatives are `client_secret_basic` (HTTP Basic authentication with the client secret) and `none` (a public client).

You won't be able to inspect stored secrets through the API. `token`, `access_token`, `refresh_token`, `client_secret` and `secret_value` are write-only. Our Java and PHP services name the multi-word ones `accessToken`, `refreshToken`, `clientSecret` and `secretValue`, while C# and Go use `Token`, `AccessToken`, `RefreshToken`, `ClientSecret` and `SecretValue`.